**Adding equity research to Claude**

Someone looking to bring equity research into Claude can find a plugin for it in the Claude marketplace. The listing is aimed at the fundamental research done by buy-side equity analysts and portfolio managers, and it presents the product as an AI-powered equity research platform that can be added to Claude. That product is Pinegap, and its address is claude.com/marketplace/plugins/pinegap.